Some messages may be missing when Claude lists a mail folder, searches one, or searches a shared mailbox through the Microsoft 365 connector. Emails are omitted from these results if their Microsoft Purview label is blocked or can't be determined. Trying to open a blocked email directly, or any attachment on it, returns a notice rather than the content. An organization turns on this behavior with sensitivity label blocking, which Enterprise plans have in beta.